Menu costing is finished, and a restaurant back-office assistant now needs a supplier-ordering prompt and different tools. Its history already starts with a summary followed by several recent turns, and the developer fears the swap will spoil the summary.

With on-demand compaction on the Claude API (beta `compact-2026-09-04`), the summary is a signed `compaction` block, and it stays acceptable under any later `system` or `tools`. Changing either has one possible effect: the thinking in the turns kept after the block can become invalid.

To avoid even that, use two requests:

1. Send the whole conversation, under the current `system` and `tools`, with `"compaction": {"type": "summarize"}`, so that no turns are kept.
2. On the next request, put the new block first, add the new `user` turn, and send the ordering prompt and tools.

With no kept turns, there is no kept thinking to invalidate. Both requests carry the beta header.